**`fileCheckpointingEnabled` in local Code sessions**

`fileCheckpointingEnabled` is a key in Claude Code's managed settings. Claude Desktop v7.37095.0 (2026-11-24) changed local Code sessions so that they save no file snapshots where the key is `false`. With no snapshots saved, Rewind restores only the conversation, and the session's files are not brought back.

```json
{
  "fileCheckpointingEnabled": false
}
```